Later permission checks depend on having saved the `scope` value from a Zoom OAuth token exchange, so it is stored together with the access token, the refresh token and an expiry. That expiry is derived from the response's `expires_in` field:

```javascript
expiresAt: Date.now() + (expires_in * 1000)
```

All four inputs, `access_token`, `refresh_token`, `scope` and `expires_in`, are read from the exchange response and passed to `saveTokenToDatabase`. This is how the example callback `handleOAuthCallback` works in the Authorization Patterns reference of the partner-built Zoom plugin for Claude.